**Picking between Claude Managed Agents and Amazon Bedrock for a browsing agent. Does that choice affect whether I get the browser toolset?**

It decides it. The browser use tool (`browser_toolset_20260801`) isn't currently available in Claude Managed Agents, whereas it is stable on Amazon Bedrock. The full set of platforms where it has stable status is:

- Claude API
- Claude Platform on AWS
- Amazon Bedrock
- Amazon Bedrock (bedrock-runtime)
- Microsoft Foundry
- Claude Models on Google Cloud (Anthropic managed)
- Claude Models on Google Cloud (Google managed)

The tool is a client toolset, so your application operates the browser and runs each call Claude makes, whichever of these platforms serves the model.